A developer defining a code reviewer in Claude Managed Agents has three settings to place: a model such as `claude-opus-5-6`, a system prompt such as "You are a senior code reviewer. Be thorough and constructive.", and a list of tools. With the `managed-agents-2026-04-01` beta, all three belong to the agent definition. They are written as the keys `model`, `system` and `tools`, directly at the top level of the `POST /v1/agents` request body, next to the agent's `name`.